City planning offices use a map-styling agent that writes and executes its own scripts in a cloud container. By habit, the platform team gives every workload a mounted token proving its identity and lets it query the cloud's instance-information address.

For an agent working for a Linked billing customer (Claude Platform OAuth, a Beta Service), remove both. The sandbox gets no mounted identity token and no access to a cloud metadata server.

The reason is what either path could yield: a JWT. Your app's client authentication relies on a JWT from your identity provider, and your federation rules match JWTs too. If code in the sandbox obtained one that matches either, it could authenticate as your app or as one of your service accounts. The planning office's OAuth access token can bill only that office, and withholding these two paths keeps the generated scripts from acquiring a broader identity.